**MCP Tasks: server requirements**

MCP Tasks on Claude Managed Agents works with MCP servers that support two things: the MCP Tasks extension and protocol version 2026-07-28. A server that supports both can run a long call as an MCP Task, meaning a background job of up to 24 hours. Anthropic stated these conditions in its beta announcement of December 9, 2026.